**From "Log this call" to a HubSpot record**

Turning a three-word request into a HubSpot call activity takes six stages in one of Anthropic's worked examples. First the intent is identified, and second the context is gathered from the calendar. Third, the contact and deal are resolved in HubSpot. The fourth stage executes the write, the fifth is an approval gate, and the sixth reports back to the user. This ordering comes from the log-call example, `log-call-happy-path.md`, written for the crm-autopilot skill of the small-business plugin in the anthropics/knowledge-work-plugins repository.